**My audio block vanished in Python**

*I return an `audio` block from my Agent SDK tool. Claude acts as if nothing came back, and I see a warning in the logs. A colleague says audio works in their TypeScript project. What's going on?*

You're both seeing expected behavior, because the two Claude Agent SDK languages treat audio differently. The Python SDK removes `audio` blocks from the custom tool's result and logs a warning, so that block never reaches Claude.

The TypeScript SDK keeps the audio by writing it to disk. What Claude receives there is a text block containing the path of the saved file, not the audio block itself.